**Q: Say a customer sends a long RFQ and one part is missing its material. I'm assuming claude-for-manufacturing still prices everything else rather than giving up on the whole thing?**

That assumption holds. Under the intake form contract in the claude-for-manufacturing plugin, the `quote-build` skill blocks a single line and still quotes the others in two situations.

The first is incomplete data: the line has no quantity, or its `material` is null. `quote-build` quotes the remaining lines and lists what is blocked and why.

The second is a decision: the line's `line_bid_decision` is `declined`. The other lines are quoted, and the declined line is listed as not quoted, by the estimator's decision.